**api-mocking (Postman plugin)**

`api-mocking` is part of the Postman plugin for Claude. Its listing describes three cases for using it. One is when something such as a frontend, a client or a demo needs an API that isn't built or isn't reachable yet. Another is when other teams should build against an API before it ships. The third is a direct request to the agent to mock an API.